Suppose that your self-hosted Claude Managed Agents deployment normally deletes a session's `/workspace` files after 7 idle days, and you recovered the database from a backup 3 days ago. It is too early to turn idle cleanup back on, because a full 7 days must pass first. With a different usual limit, that limit sets the wait. The clock starts at the database restore, after which cleanup can remove files that are still needed.